`Crew_Manuals: https://docs-mcp.example.corp/mcp` is the draft entry from a developer at a yacht-charter company who wants Claude Enterprise to reach an internal manuals server. In an MCP tunnel on Docker Compose, an entry like this is a route, a name paired with an internal URL under `routes` in `config/mcp-proxy.yaml`. The draft breaks the format in several places.

- **Name:** only lowercase letters, digits, and hyphens are allowed, so the capitals and the underscore have to go. `crew-manuals` would be valid.
- **Internal URL:** the form is `scheme://host:port` with no path, so add the port and drop `/mcp`.
- **HTTPS:** an `https://` URL also needs `include_system_cas` or a mounted `ca_file` from the proxy settings.

A well-formed plain HTTP route looks like this:

```yaml
routes:
  docs: http://docs-mcp.example.corp:8080
```